**Beyond templates, does the documentation skill in Anthropic's Engineering plugin follow any general rules for good technical writing?**

It lists five numbered principles. In order, the `documentation` skill from the Engineering plugin in anthropics/knowledge-work-plugins names them "Write for the reader", "Start with the most useful information", "Show, don't tell", "Keep it current" and "Link, don't duplicate". They appear separately from the skill's outlines for its five document types (README, API documentation, runbook, architecture doc and onboarding guide), and each principle carries a one-line explanation of what it means in practice.